Marguerite maintains her company's OAuth 2.0 server. The support team and the finance team both use Claude in their own Slack channels, and she wants to tell their requests apart before handing out access to the billing API.

With a Claude Tag authorization server connection, Claude presents an identity token to her server, and that token names two things: her organization and the agent making the request. An agent is Claude's identity in one Slack channel, so the support channel and the finance channel arrive as different agents. Her server decides whether to issue an access token for each one, which means she can grant one to the finance channel's agent and refuse the other.

The identity token is based on the Workload Authorization Grant draft specification, published at `https://datatracker.ietf.org/doc/draft-carleton-workload-authz-grant/`. Her allow rules need upkeep, since agent IDs change, for example when a Slack channel is deleted and recreated.